**How to map a model template before entering data**

Templates for integrated financial models differ in how they name and organize their tabs. For that reason the 3-statement-model skill, part of Anthropic's anthropics/financial-services repository, has Claude review every tab before populating anything.

1. **List the tabs that exist.** Not all templates include every schedule.
2. **Find the three main statements.** The Income Statement commonly sits on a tab called IS, P&L or Income Statement. The Balance Sheet is usually BS or Balance Sheet, and the Cash Flow Statement is CF, CFS or Cash Flow.
3. **Find inputs and controls.** Driver assumptions and inputs tend to be under Assumptions, Inputs or Drivers. The error-checking dashboard is commonly Checks, Audit or Validation.
4. **Find the supporting schedules.** WC or Working Capital holds the Working Capital Schedule. DA, D&A, Depreciation or PP&E holds the Depreciation & Amortization Schedule. Debt or Debt Schedule holds the Debt Schedule, and NOL, Tax or DTA holds the Net Operating Loss Schedule.
5. **Note template-specific tabs** that match none of these common names.
6. **Trace dependencies,** such as which schedules feed into the main statements.
7. **Separate input cells from formula cells** on each tab.
8. **Confirm with the user.** Claude is to show the tabs and sections it has identified and get confirmation before touching any cells.

That confirmation is the first of five checkpoints. The other four come after the historicals, the Income Statement projections, the Balance Sheet and the Cash Flow Statement. The skill tells Claude not to populate the entire model end-to-end and present it complete, so that errors are caught early.